**Logging what was uploaded and when**

Henrik runs the build pipeline for a game studio. After each upload of revised skill files, his script appends the local clock time to a spreadsheet, because he wants a history of revisions.

The Claude API's reply is a better basis for that history. The beta Create Skill Version method (`POST /v1/skills/{skill_id}/versions`) returns a `BetaSkillVersion` object, and an example 200 response looks like this:

```json
{
  "id": "id",
  "created_at": "2024-10-30T23:58:27.427722Z",
  "description": "description",
  "name": "name",
  "skill_id": "skill_01JAbcdefghijklmnopqrstuvw",
  "type": "skill_version"
}
```

Henrik can log `id` and the `created_at` timestamp, keep `skill_id` to show which skill the entry belongs to, and add `name` and `description` for readability. The `type` field has the value `"skill_version"`. Since the format and length of skill IDs may change over time, his log should not assume a fixed width for them.